Vim users can keep their familiar keybindings in Claude Code. The option lives under Editor mode, which you reach by running the `/config` command, so the path is `/config` → Editor mode. Choosing between a light and a dark appearance happens in the same place: `/config` is also the Claude Code command for setting light or dark mode.